Whether a SaaS review in Anthropic's commercial-legal plugin is tied to a specific matter depends on the `Enabled` setting under `## Matter workspaces` in the practice-level CLAUDE.md. In-house users have `✗` by default, so practice-level context is used and the matter machinery stays invisible. With the setting enabled and no active matter, the user is asked which matter the review is for and can either run `/commercial-legal:matter-workspace switch <slug>` or answer `practice-level`. The saas-msa-review skill gives Claude this check.